**A formula mistake that recalculation does not catch**

Excel may offer to repair a workbook even after it passed a LibreOffice recalculation without complaint. One cause named by Anthropic's xlsx skill is a function called with too few arguments: for `=ROUND(A1)`, LibreOffice simply produces a value and nothing is flagged. The skill contrasts this with a forgotten closing parenthesis. A formula lacking its `)` does get caught, and the recalculation check labels it `unbalanced brackets`.